"The consulting model should be brief" sits in the prompt of a browser agent that compares used-car listings, yet the plans that come back still run long. The developer wonders whether the stronger model ever sees that sentence.

It does. With the Claude API advisor tool (`advisor_20260301`, beta), an executor model does the task and consults a higher-intelligence advisor model. The advisor receives your system prompt and your user messages, but it gets them as quoted context about the executor's task. A third-person description is therefore followed much less reliably than an instruction that speaks to the advisor directly.

Rewrite the sentence in the second person and name the advisor. A line in the user message was the most effective placement that Anthropic tested:

```text
(Advisor: please keep your guidance under 80 words. I need a focused starting point, not a comprehensive plan.)
```

The advisor can still exceed this soft limit.